Mei manages a mobile product and wants summary numbers about user sessions and errors from Datadog, not thousands of individual records. She also needs to see which of the company's apps are set up for this data.

Datadog's RUM events cover sessions, views, actions, errors and resources. The `datadog-api` skill in Anthropic's claude-tag-plugins repository includes a Datadog REST API reference that lists three endpoints for her task:

```
POST /api/v2/rum/analytics/aggregate
GET /api/v2/rum/applications
GET/POST /api/v2/rum/config/metrics
```

The aggregate call summarizes RUM events and takes the same shape as log aggregation, so an engineer who has aggregated Datadog logs can reuse that request structure. `GET /api/v2/rum/applications` lists the RUM applications. The `config/metrics` path accepts both `GET` and `POST` and handles custom RUM-based metrics.